A platform engineer is reviewing a chat front end before connecting it to a shared workspace. He wants to know whether someone typing in chat could wipe things out, reach stored secrets or attach new resources.

The TypeScript MCP server for Claude Managed Agents, in anthropics/claude-quickstarts at `managed-agents/mcp-server-typescript`, offers nine tools and deliberately omits several endpoints, each for a stated reason:

- `sessions.delete` and `environments.*` are left out as destructive infrastructure operations.
- `vaults.*` and `credentials.*` are left out because they deal with secrets.
- `sessions.resources.add` is left out because it needs tokens or file IDs that the chat user won't have.

Since none of these is registered as a tool, the model on the chat side has no tool for calling them through this server.